Developer access to Claude Models on Google Cloud (Anthropic managed) takes four steps, which each developer does in order in their own terminal:

1. Set the project in gcloud.
2. Grant the account `roles/claude.user` on the project.
3. Sign in with Application Default Credentials (ADC).
4. Set two environment variables, `ANTHROPIC_GOOGLE_CLOUD_PROJECT` and `ANTHROPIC_GOOGLE_CLOUD_WORKSPACE_ID`.

Someone who only wants Claude Code stops after step 3, since Claude Code reads the project ID and workspace ID from its own settings file.